**CLAUDE_CODE_SUBAGENT_MODEL**

`CLAUDE_CODE_SUBAGENT_MODEL` is an environment variable that overrides the model of every agent in a Claude Code dynamic workflow at once. A dynamic workflow is a run in which Claude writes a JavaScript script that spawns many subagents. Ordinarily those agents run on the session's model, and the script may route individual stages to other models as steered by the user's prompt. The variable acts on all the agents together and does not target a single stage.